**New to this. What's the minimum setup to get my agent's conversations saved to S3 with the Claude Agent SDK for Python?**

Copy the SDK repository's S3 reference adapter, `s3_session_store.py`, into your project; it is unpackaged reference code, not maintained for production. `boto3` is not a dependency of `claude-agent-sdk`, so install both:

```bash
pip install claude-agent-sdk boto3
```

Then build the store and pass it as `session_store`:

```python
import anyio
import boto3

from claude_agent_sdk import ClaudeAgentOptions, ResultMessage, query
from my_project.stores import S3SessionStore  # your copy of this file

store = S3SessionStore(
    bucket="my-claude-sessions",
    prefix="transcripts",
    client=boto3.client("s3", region_name="us-east-1"),
)


async def main() -> None:
    async for message in query(
        prompt="Hello!",
        options=ClaudeAgentOptions(session_store=store),
    ):
        if isinstance(message, ResultMessage) and message.subtype == "success":
            print(message.result)


anyio.run(main)
```

Messages are mirrored to S3 automatically, with no save call of your own.